**How to start asking Claude about a fund's books with Ceviche MCP**

Ceviche MCP is the connection that lets Claude read a team's books in Ceviche, a finance operations platform for venture funds and fund administrators. Three things are involved in putting it to use.

1. **Have it turned on for the team.** Ceviche MCP is enabled per team. To have it turned on, contact Ceviche at operations@ceviche.ai.

2. **Sign in with a Ceviche account.** Each user signs in with their own Ceviche account. According to Ceviche's marketplace listing, Claude then sees exactly what that user can see in Ceviche, and nothing more. A record that the user cannot view in Ceviche is therefore outside Claude's view as well.

3. **Ask a question in plain language.** The supported topics include spend, pending approvals and allocations. Questions along these lines fit:
   - "What did we spend by vendor last quarter?"
   - "Break down this month's spend by project and by entity."
   - "Which bills are waiting on approval, and who are they waiting on?"
   - "How was this bill allocated across funds?"

Behind these questions, Ceviche MCP makes five tools available to Claude:

- `aggregate`
- `describe`
- `fetch`
- `search`
- `whoami`

Spend can be examined along five dimensions: vendor, entity, project, month or quarter. Approval questions cover both the bills that are pending and the people who have yet to act on them, and allocation questions concern how one bill was split among funds.